BlueFlame AI's COO, Henry Lindemann, credited the company's Claude-powered analysis capability with business results. "We're able to do something unique in the market," he said in Anthropic's case study. He continued: "It's driving client acquisition and retention, while proving that generative AI really works for investment firms." BlueFlame's clients are lean investment teams with institutional-scale analysis needs.